**A status that polling alone won't change**

Automation that detaches an Amazon S3 bucket from its final workspace and then waits for the status to move on will keep waiting. With customer-owned storage for Enterprise Frontier Safeguards (EFS, in beta), the state that follows the last Admin API detach persists until someone acts. Reattaching the bucket to a Claude workspace ends it, and so does deleting the bucket's External Storage (Anthropic's record of the bucket). That persistent state is named `draining`.